Plugins or MCP servers may hand a harness the same tool definitions in a different sequence on each Claude API request. That shuffle leaves earlier reasoning valid on models such as Claude Fable 5.2, because the preserved-thinking check matches tools by name instead of by position. A second allowance is temporary. As long as no tool result, tool-search result or `tool_addition` has named it, a `defer_loading` tool is left out of the check; the exemption ends with the first such mention.